The MCP (Model Context Protocol) server types reference in the plugin-dev toolkit's mcp-integration skill, in anthropics/claude-plugins-official, shows three ways to authenticate an HTTP MCP server in a Claude Code plugin. Each goes in a `headers` object. The patterns are token-based, API key and custom auth, in that order:

```json
{ "headers": { "Authorization": "Bearer ${API_TOKEN}" } }
```

```json
{ "headers": { "X-API-Key": "${API_KEY}" } }
```

```json
{ "headers": { "X-Auth-Token": "${AUTH_TOKEN}", "X-User-ID": "${USER_ID}" } }
```